**I gave my Claude agent a memory store and plan to tune it against our eval. How do I know the score reflects the memory at all?**

Test the wiring in both directions. Disable the memory store and confirm that the score drops. Then enable it and read the transcripts to confirm that it actually engages during the runs.

The same check applies to any mechanism the score is supposed to depend on, such as a tool or an instruction file. If the score barely moves either way, the eval isn't measuring the lever you plan to pull, and rounds of tuning against it won't tell you whether your changes helped. Do this before the first full pass and again before the first round of tuning.